"Avoid Duplication" is one of the code reuse rules in the Python MCP server guide of Anthropic's mcp-builder skill (anthropics/skills repository). It states: "NEVER copy-paste similar code between tools". A developer who writes similar logic twice should extract it into a function. Common operations like pagination, filtering, field selection and formatting should be shared among the server's tools, and authentication/authorization logic should be centralized.